**`claude --advisor` quits with an error at launch. Why?**

Claude Code refuses to start with the `--advisor` flag, which picks the deprecated advisor (a second model Claude consults mid-task), in four cases:

* The session's main model doesn't support the advisor.
* The model you requested can't act as an advisor. Haiku 4.5 is an example.
* An `availableModels` allowlist excludes the model you requested.
* You asked for Fable, and your account still requires the consent to bill Fable usage to usage credits.

Background sessions are the exception. If you start one with `--advisor` and any of these conditions holds, Claude Code starts it without the advisor instead of exiting, so a running background session doesn't prove the advisor was accepted.